**Claude Sonnet 5.5 compatibility in both directions**

Claude Sonnet 5.5 accepts replayed `thinking` blocks from Claude Sonnet 5, Claude Opus 4.8, Claude Haiku 4.5, earlier models and Claude Haiku 5.5. In the other direction, its blocks are readable by Claude Opus 5.5, Claude Fable 5.2, Claude Mythos 5.2, Claude Opus 5.6 and Claude Sonnet 5.6, and by no other different model. Claude Sonnet 5 is absent from that second list, so a server-side fallback to it loses the blocks for that request. The pairings apply on each platform offering both models, subject to account rules.